**Claude Mythos 5.1 and its place among Claude models**

Claude Mythos 5.1 is the same model as Claude Fable 5.1. The two share specifications and pricing, and they differ in who may use them. Claude Mythos 5.1 is offered only to organizations that Anthropic has verified through one of its verification programs. An organization that wants access applies to the program covering its use case. The Cyber Verification Program is one example of such a program.

The model was released on September 1, 2026. Its lifecycle status is Active (verification required), which combines two statements: the model is in service, and the verification condition applies. Anthropic's retirement commitment is that Claude Mythos 5.1 will be retired no sooner than September 1, 2027. That date is the earliest possible retirement and does not fix the actual day.

Active status does not mean newest. Claude Mythos 5.2 is the current Mythos model, and Anthropic publishes a migration guide describing what changes when moving from Claude Mythos 5.1 to Claude Mythos 5.2.

Two dates describe what Claude Mythos 5.1 knows. The reliable knowledge cutoff is the date through which a model's knowledge is most extensive and reliable, and for Claude Mythos 5.1 it is June 2026. The training data cutoff is listed separately and is June 2026 as well. Both fall a few months before the September 2026 release, so events from July and August 2026 lie past both cutoffs even though they precede the launch.